**Worked Example: One Create-Meeting Command Under Stress**

This example follows a single request through the high-volume meeting pattern described by the Zoom plugin, the partner-built Claude plugin in Anthropic's knowledge-work-plugins repository. The architecture has a command path, a webhook ingress path and a recovery path, and the request starts on the first.

1. **Arrival.** A service asks for a new meeting. The request enters through the API Gateway and goes to the Command Service, which relies on an Idempotency Store, a Token Broker, the Zoom REST API and an Outbox / Queue. The request carries an idempotency key, an identifier that marks repeats of the same request, because the pattern requires one on every meeting-creation request.

2. **Token contention.** Suppose several workers need a token refresh at the same moment. The pattern's answer is that a single token broker performs the refresh under a distributed lock, a lock shared across processes or machines.

3. **An error from Zoom.** The call to the Zoom REST API returns `429`. The system retries with jitter, which is random variation added to retry timing, and then queues the request for a delayed retry. A `5xx` response is treated the same way.

4. **An outage.** Suppose the trouble turns out to be a downstream Zoom outage. The circuit breaker, a component that halts calls to a failing service, opens, and the create command stays queued.

Webhook events are not handled by any of these steps. They have their own ingress path, in line with the core rule that the command plane and the event plane are kept separate.